A department head is choosing AI training for a mixed group: two technicians who work at the bench, a bioinformatician who writes pipelines all day, and a physician who runs clinical studies. Half of them have never typed a prompt, and he worries that any course will either lose the beginners or suit only the coder.

Claude Academy's AI Fluency for Scientists (beta) is aimed at all of these people. Its audience is working scientists in the life sciences, whether their work is bench, computational or clinical. It requires no AI experience, so the technicians and the physician can begin alongside the bioinformatician without first learning AI tools elsewhere. If a colleague from outside the life sciences asks to join, the department head should mention that life scientists are the stated audience.